Sensitivity label blocking, an Enterprise plan feature with some exceptions, filters what Claude's Microsoft 365 connector will read. In SharePoint and OneDrive it covers Word, Excel, PowerPoint, PDF, and MP4 files, and in Outlook it covers email. The connector refuses any of these that carry one of the Microsoft Purview labels the organization chose. It also refuses items it checks when it can't determine their label. One gap remains: if Microsoft reports no label for a file that is in fact labeled, Claude can still read that file.